**Preview impact** is an option on the tenant Config page in Claude for Government. After changing a setting and before saving it, a tenant administrator selects **Preview impact** to see what each organization has now and what it would get. It isn't available for settings whose values are hidden for security reasons, for example settings that can contain authorization tokens.